An in-house counsel at a logistics firm in Osaka kept switching between Claude and a separate research site whenever a question about Japanese law came up. She wanted to reach legal materials without leaving the conversation.

The Legal Brain Agent MCP server, a plugin on the Claude marketplace, is aimed at her kind of user: its listing names lawyers and corporate legal professionals. The server is what connects Claude to the data, and it lets those users access what the listing calls "Japan's top legal database" directly from Claude.

There is a condition. A note in the Japanese text says 「ご利用には、LegalBrain エージェントのご契約(有料)が必要です」, meaning that use requires a paid LegalBrain エージェント contract. Clicking "Add to Claude" is therefore not enough on its own; her company would need that paid contract before she could use it.